Judging Claude Code only by its model's benchmark scores and test-task results reflects what Anthropic called, in May 2026, one of the most common misconceptions about the product: that the model alone defines what it can do. Anthropic's article on large codebases holds that the ecosystem assembled around the model has more influence on real performance than the model by itself. The term the article uses for that surrounding ecosystem is the harness.